Some requests from a brewery's batch-log analyzer began getting blocked right after an admin relabeled the organization as serving outsiders, although only employees use the tool. The developer looks for a way to flip the label back.

The label is the use setting in the Verification Portal, which the portal can ask about before a company accepts the terms for Enterprise Frontier Safeguards (EFS, in beta on Claude Platform). Switching to **Customer use** ends access that's only for internal use and can block some requests, which matches the symptom.

An organization can't switch from **Customer use** back to **Internal use** by itself, so the brewery must contact Anthropic support. The same holds for a record that an organization doesn't process protected health information (PHI): the organization can't remove it, and has to contact support.